**Q: Can I try the rule engine from the Claude Cookbook's content policy enforcement guide before making any API calls?**

Yes, since the engine involves no model. Hand-write rules and a fields dict in Python, as in the guide's synthetic demo:

```python
from engine import evaluate

demo_rules = [
    {"id": "bonus_cap_flag", "action": "flag",
     "when": {"field": "bonus_amount_usd", "op": "gt", "value": 1000}},
    {"id": "nj_bonus_cap_block", "action": "block",
     "scope": {"field": "state", "op": "eq", "value": "NJ"},
     "when": {"field": "bonus_amount_usd", "op": "gt", "value": 1000}},
]
print(evaluate(demo_rules, {"bonus_amount_usd": 1500}, {"state": "CA"}).explain())
```

The $1500 bonus gives FLAG with context `{"state": "CA"}`. Switching to `{"state": "NJ"}` gives BLOCK, because the New Jersey-scoped block rule now applies. Setting `bonus_amount_usd` to `None` gives NEEDS_REVIEW, as the amount can't be determined. These rules are invented and don't represent real advertising requirements.